Marcus, a contracts manager, needs a number in a vendor contract changed from twelve to twenty-four and isn't sure how much surrounding text to touch.

The vendor-agreement-review skill in the commercial-legal plugin of Anthropic's claude-for-legal repository has Claude default to the smallest edit that achieves the team's playbook position, moving up only when needed:

- A word comes before a phrase, as in "twelve (12)" → "twenty-four (24)".
- A phrase comes before a sentence, as in "paid by the Buyer" → "paid and payable by the Buyer".
- Restructuring a subclause comes before replacing the sentence, for example adding "(a)" and "(b)" to split a compound condition.
- A sentence is replaced before the clause is.

Marcus's change fits the first step, so only those words are marked. The skill prefers this because small edits are faster to read, understand and accept.